# Code review: a `WorktreeCreate` hook for Claude Code

A teammate proposes this hook in `settings.json` so that `claude --worktree` produces an SVN working copy instead of a git worktree:

```json
{
  "hooks": {
    "WorktreeCreate": [
      {
        "hooks": [
          {
            "type": "command",
            "command": "bash -c 'NAME=$(jq -r .name); DIR=\"$HOME/.claude/worktrees/$NAME\"; svn checkout https://svn.example.com/repo/trunk \"$DIR\" && echo \"$DIR\"'"
          }
        ]
      }
    ]
  }
}
```

**Approved: input handling.** The worktree name arrives as JSON on stdin, and reading it with `jq -r .name` is correct.

**Change requested: output.** The hook's job is to print the path of the directory it created, which Claude Code uses as the session's working directory. Here the `svn checkout` output isn't redirected, so it is printed along with the path. A hook that prints something other than the created directory can leave Claude Code unable to enter the worktree at startup. In that case Claude Code prints an error naming the path and exits with code 1. The same failure can occur when the directory is deleted after setup. Send the checkout output to stderr:

```bash
svn checkout https://svn.example.com/repo/trunk "$DIR" >&2 && echo "$DIR"
```

**Change requested: local configuration.** The pull request also adds a `.worktreeinclude` file, which normally carries gitignored files such as `.env` into new worktrees. It has no effect here. A `WorktreeCreate` hook replaces the default git behavior, so `--worktree` doesn't process `.worktreeinclude`. Add a copy step for the local configuration files inside the hook script.